`delta.stop_reason` is the path to the reason that generation ended in the Claude API's raw Server-Sent Events (SSE) stream. It belongs to the `message_delta` event, and `"end_turn"` is an example of its value. The `message_stop` event that closes the stream is no help for this purpose, since `type` is its only field.

```
event: message_delta
data: {"type":"message_delta","delta":{"stop_reason":"end_turn"},"usage":{"output_tokens":12}}

event: message_stop
data: {"type":"message_stop"}
```